**Start all and Do it here**

**Start all** and **Do it here** are two buttons for tasks that Claude suggests in the Claude Desktop Code tab, on the current layout in local, SSH, and cloud sessions. **Start all** applies when Claude suggests more than one task together: each task gets its own session, a separate conversation with its own history, and they run in parallel. **Do it here** keeps the work in the session you're in by sending it to Claude as a message.